**Q: I'm new to this. I'd like to reuse the Claude Cookbook's delegation example for my own field instead of product marketing. Which parts do I edit?**

Three things, according to the Claude Cookbook's Python recipe "Orchestrator workers" (December 19, 2024). First, modify the orchestrator prompt. The orchestrator is the LLM that analyzes the task and splits it into subtasks, so this prompt is where you guide decomposition for your domain.

Second, adjust the worker prompts. Workers are the LLMs that each carry out one subtask, and their prompts are the place for domain-specific instructions.

Third, add context parameters relevant to your application. The orchestrator receives the task and context when planning, and each worker gets any additional context provided, along with the original task and its own subtask description.